**We run self-hosted Managed Agents workers in Docker. How long a grace period should shutdown get? Is the default enough?**

Raise it. By default, Docker follows the stop signal with SIGKILL after 10 seconds, and a killed worker runs no teardown. A self-hosted worker for Claude Managed Agents (beta) needs time to end an in-flight tool call and to upload changed files to any attached memory store.

Stop the worker with SIGTERM and add the matching flag to `docker run`:

| Worker | Flag |
| --- | --- |
| Python | `--stop-timeout 210` |
| Others | `--stop-timeout 60` |

Under an orchestrator, set the termination grace period to the same number of seconds: 210 for Python, 60 otherwise. The extra time helps only if SIGTERM cancels the worker. The `ant` CLI handles that itself, while an SDK `EnvironmentWorker` needs your signal handler or your server's shutdown hook.